**One check-gateway run passed. Does that cover both ways of sending the agent token?**

*Some of our agents use `auth` and others use `agent_token_header`, all behind the same MCP gateway.*

No. On self-hosted Claude Managed Agents, `cma-server check-gateway` sends valid and invalid agent tokens (short-lived signed JWTs that name an agent), and a single run exercises a single header. With no extra flag, that header is `Authorization`, which `auth` entries use. Entries with `agent_token_header` send the token in `Agent-Identity-Token`, so run the command again with `-agent-token-header`:

```bash
./cma-server check-gateway -config check-gateway.yaml -agent agent_011CYm1BLqPXpQRk5khsSXrs \
  -url https://mcp-gateway.example.com/tickets -agent-token-header
```

The command sends no vault credential, so it always fails if the receiver needs one to list tools.